**I'm new to this. If I want Claude to look at our invoices through the PaperOffice plugin, I have to attach each one to the chat first, right?**

No, uploads into the chat aren't part of how it works. With the PaperOffice plugin from the Claude marketplace, you connect your company account, and Claude then works on the documents where they already are. The files stay in PaperOffice, a document management system (DMS), and Claude handles them in place. PaperOffice names invoices, contracts, delivery notes, HR files, scans and phone photos as the kinds of business documents Claude can work with after the account is connected.